`Cross-matter context` is a setting in the practice-level CLAUDE.md of Anthropic's claude-for-legal product-legal plugin. The plugin's `matter-workspace` skill, which keeps each client's or engagement's context separate, instructs Claude never to read across matters unless that setting is `on`. The skill's instructions also include a step for changes: Claude is to show the user what changed and confirm before writing.